Before a planning meeting, a cloud architect wants to list which Amazon services his team would need to run if they followed Anthropic's example for hosting the gateway. The reference deployment of Claude apps gateway on AWS, kept in the anthropics/claude-code repository under `examples/gateway/aws`, names four pieces. For compute there is a choice between ECS on Fargate and EKS. The database is Amazon RDS for PostgreSQL. AWS Secrets Manager is also part of the design. Authentication to Amazon Bedrock, the upstream, goes through an IAM role. His list therefore reads: Fargate-backed ECS or EKS, RDS for PostgreSQL, Secrets Manager, and IAM-role auth to Bedrock. He should note that this is a working example to adapt, not a supported production deployment.